**Configuring an EDR sensor for the Claude Desktop sandbox**

To put an approved endpoint detection and response (EDR) vendor's sensor in the sandbox virtual machine on Claude for Government (beta; Claude Desktop 6.6395.1 or later), an administrator supplies two values in the machine-wide Windows policy or computer-level macOS profile, next to `bootstrapUrl`. The location of the vendor's package on the device goes in `coworkEDRIntegration`, and the vendor's ID goes in `coworkEDRIntegrationVendor`. Once running, the sensor may pass prompts, files, and Claude's responses to the vendor, and its traffic falls outside the Allowed network hosts setting.